**"Not enough arguments" when fetching a file in Go**

*Compiler rejects `client.Files.Download(ctx, id)` in the Anthropic Go SDK. What's missing?*

The third argument is missing. `client.Files.Download` takes a context, the file id as a string, and an `anthropic.FileDownloadParams{}` value. You can leave that struct empty, but it has to be in the call. You get two values back, an `*http.Response` and an error. The file's content is not returned directly, so you read it from the response's `Body` and close the body afterwards:

```go
file, err := client.Files.Download(ctx, id, anthropic.FileDownloadParams{})
if err != nil {
    log.Fatal(err)
}
data, err := io.ReadAll(file.Body) // file is an *http.Response
file.Body.Close()
if err != nil {
    log.Fatal(err)
}
fmt.Println("bytes:", len(data))
```

For a file that Claude wrote during code execution, `id` is the `FileID` from the result block.